The "Write tests" template in the Claude Code communications kit names two things for Claude Code: the file to test and the scenario whose edge cases matter. Both appear as bracketed placeholders that the developer fills in with real values from their own codebase:

```
write tests for [file] that cover the edge cases around [scenario]
```

The kit is Anthropic's Help Center resource for teams launching Claude Code.